**Q: Is `task_budget` a top-level request field like `max_tokens`? And once it runs out, what stop signal do I handle?**

It sits one level down. In the Messages API the path is `output_config.task_budget`, sent with the `task-budgets-2026-03-13` beta header on a supported model. As a Python argument:

```python
output_config={
    "effort": "high",
    "task_budget": {"type": "tokens", "total": 64000},
}
```

Don't build on a stop at the budget, because the API doesn't stop Claude there. Task budgets (beta) are advisory. A supported model such as Claude Opus 5.6 reads a token countdown and paces itself, but it might occasionally run over when interrupting an action would be more disruptive than finishing it. The enforced limit is `max_tokens`, a per-request cap that truncates the response with `stop_reason: "max_tokens"`.